**I included pages of earlier reasoning in my request, yet the count barely moved. Did the endpoint ignore it?**

Possibly, and by design. Thinking blocks hold Claude's reasoning in an assistant turn, and some Claude models keep only the last turn's thinking. If the `model` you passed to the token counting endpoint is of that kind, the API strips the thinking blocks from previous assistant turns, and they contribute zero to `input_tokens`. Two limits apply to this rule. Thinking in the current assistant turn is still counted as input. And the stripping is specific to last-turn-only models: on models that keep thinking from all prior turns, the earlier blocks do count. Check which kind your model is before concluding that something was lost.